# Design note: a sales dashboard as an MCP App in Claude

**Problem.** The dashboard has several charts and is cramped in the conversation. Users want to look at it while they ask Claude follow-up questions. Claude supports this case: when the conversation is too small for an MCP App, it can show the app in the side panel or full screen.

**Placements.** On the web and in Claude Desktop, a view (one rendered instance of the app's UI) appears inline in the conversation, in a side panel with the conversation still visible, or full screen across the chat area. The side panel suits this dashboard, but some organizations and conversations don't have it, so the design can't assume it.

**Option A: large only.** The view passes `{ availableDisplayModes: ["fullscreen"] }` as the second argument of the MCP Apps SDK's `App` constructor. Claude shows a card in the conversation in place of the view, and when it calls the tool it also tries to open the side panel without a click. A user who opens the card sees the side panel, or full screen where the panel can't open. The view can stop running behind the card and then starts again from its HTML.

**Option B: both modes with a button.** The view lists `["inline", "fullscreen"]`, renders a small inline summary, and calls `app.requestDisplayMode({ mode: "fullscreen" })` directly in a button's click handler. Claude opens the side panel after the click. In a narrow window, in a browser without `Element.moveBefore`, or in another case where the panel can't open, the view opens full screen if Claude offers that mode.

**Decision.** The team chose option B, because the inline summary keeps key numbers visible in the conversation where option A would show a card.